**Q: We're on the Team plan. Network secrets in Claude Code should be available to us, correct? And what about Enterprise?**

Correct, the Team plan is covered. Network secrets let you store an API key or token on a Claude Code cloud environment so that Claude can use the key without seeing it. The feature is generally available on four plans: Pro, Max, Ultra and Team. That availability applies to Anthropic-hosted Claude Code cloud environments. For the Enterprise plan, Anthropic's changelog says that Owners can add network secrets.